**Infrastructure request: larger servers for agent fan-out**

**What we're asking for.** We request 4 vCPUs and 9 GiB of memory for each server in our self-hosted Claude Managed Agents deployment.

**The workload.** Our document-review agent uses dynamic workflows, a beta feature. Given hundreds of documents, it writes a script that starts one agent per document and combines the findings, and the server runs that script in the background as a workflow run.

**Why the recommendation applies to us.** The size of 4 vCPUs and 8 GiB isn't stated for every deployment. It's for servers whose runs often approach 128 workflow agents working at once. That is the ceiling per server while `scheduler.max_concurrent_turns` keeps its default, as ours does. Our review runs regularly come close to it, so we meet the condition.

**Peak activity.** Those 128 workflow agents come on top of 128 other turns, which means a single server may be handling up to 256 things at one moment.

**How the figures are built.**

| Resource | Base recommendation | Files API adjustment | Request per server |
|---|---|---|---|
| CPU | 4 vCPUs | none | 4 vCPUs |
| Memory | 8 GiB | plus 1 GiB | 9 GiB |

We use the Files API, which is why the memory request is 1 GiB above the base while the CPU request matches it.

**Implementation.** The deployment is on Kubernetes. We'll set the CPU through `requests.cpu` and the memory through `limits.memory`, both under `server.resources` in the server values file.